A hostname such as `docs.<your-tunnel-domain>` is assigned under your tunnel domain to each Model Context Protocol (MCP) server you expose with MCP tunnels on Claude Platform (research preview). You can use it in two places: attached to an agent in the Claude Console, or passed to the Messages API through the MCP connector. The proxy in your network routes by this name and validates that upstream IPs are within an allowed range.